**Account binding of thinking blocks**

Claude Opus 5.6 thinking blocks are tied to an account: they work in the one that produced them or in a linked one, and the API drops them anywhere else. On the Claude API, "account" means organization. If you operate several, route each stored conversation back through the account it came from. To relocate conversations among your own organizations, ask your account team about linking them.